# Exercise: predict the edits for a move to Claude Opus 4.8

A coding agent shows Claude's reasoning to its users in a side panel. Its Messages API requests include this fragment, where `N` stands for a token budget, and they also prefill the assistant message to force a response format.

```text
temperature: 0.2
top_p: 0.9
thinking: {type: "enabled", budget_tokens: N}
```

The team runs `/claude-api migrate`, the `claude-api` skill's subcommand for moving code to a newer Claude model, with Claude Opus 4.8 as the target. What happens to each part?

## Solution

1. **`temperature` and `top_p` are removed.** For Claude Opus 4.8 and Claude Opus 4.7 the skill strips both, and `top_k` as well if present, as a breaking parameter change.
2. **The thinking setting is converted.** The `enabled` type with `budget_tokens` is rewritten as `thinking: {type: "adaptive"}`.
3. **Summarization is switched back on.** The side panel surfaces reasoning to users, so the skill adds `thinking.display: "summarized"`. On Claude Opus 4.8 and Claude Opus 4.7 this opt-in deals with a silent default.
4. **The prefill is replaced where applicable.** Assistant-message prefill patterns are converted to structured outputs when that fits.
5. **An effort level is recommended.** This is a coding and agentic use case, so `xhigh` is the suggested starting point for `output_config.effort` on either of those two models.

## Follow-up

Is the team finished when the edits end? It is not, because the skill hands over a checklist for the developers to verify themselves. Integration tests, length-controlling prompts, and fresh cost and rate limit baselines are its typical items.